**Which Claude models can be reminded to send updates?**

Nine models are on the supported list. Three are Fable models (`claude-fable-5-2`, `claude-fable-5-1`, `claude-fable-5`), two are Mythos (`claude-mythos-5-2`, `claude-mythos-5-1`), two are Opus (`claude-opus-5-6`, `claude-opus-5-5`) and two are Sonnet (`claude-sonnet-5-6`, `claude-sonnet-5-5`). Zero data retention (ZDR) eligibility holds, though Covered Models are subject to restrictions. These terms describe the Claude API's beta pattern for reminding a quiet agent to send progress updates, which uses the header `thinking-display-updates-2026-08-18`.